During code review for an audiobook service, a teammate suggests giving the small logo inside the "Sign in with Claude" button a text description, so that listeners who use a screen reader know what the picture shows.

The Claude button for Claude Platform OAuth takes the opposite approach. Its words already name it, so the logo is hidden from screen readers. In the HTML version, `aria-hidden="true"` on the SVG element does this:

```html
<svg xmlns="http://www.w3.org/2000/svg" viewBox="0 0 24 24" width="20" height="20" aria-hidden="true">
```

The service's phone app needs the same care. A button built without HTML, such as in a mobile or desktop app, uses the logo file `claude-logo.svg`, and the logo should be hidden from screen readers in that button too. Claude Platform OAuth is in beta, so it can change and might not be suitable for production use.